**Verified, inferred, unknown: what do these labels mean on a lead-finder contact?**

They are the three contact confidence levels used by the lead-finder skill in Anthropic's Small Business plugin, and its output template requires one on every contact row, under the heading "Contact confidence is not optional". A contact is "verified" when the address or number came from a source that confirms it. It is "inferred" when it was constructed from a pattern, such as a standard email format. It is "unknown" when no route was found. The level appears in the Contact confidence column of the XLSX prospect list.